"The model is an accelerator, not an authority" is how one CTO explained an explicit rule that responsibility for whatever lands in the repository stays with engineers. His company, which had put Claude Code on every engineering laptop, also made AI proficiency part of its engineering performance framework. The speaker, quoted in Anthropic's case study, was Fabio Rapposelli of the payment network Satispay.